# Allowed characters in the AWS folder path on an SSH host

Letters, digits, and the symbols `. _ @ + = : ~ -` are the only characters permitted in folder names along the path to the AWS files on the host of a Claude Desktop SSH remote session on Amazon Bedrock. The home directory's own path counts, and the limit covers `~/.aws` as well as a folder set with `inferenceBedrockAwsDir`. Any other character, a space for example, gets the session refused with `Couldn't start Claude Code on <host>`.